**Partway through a long session with big repos, Git requests on our self-hosted Claude Managed Agents server began returning `403`. The token is fine. Is there a quota?**

There is, and a `403` is how it shows up. `git.max_session_transfer_bytes` (`CMA_GIT__MAX_SESSION_TRANSFER_BYTES`) limits the Git traffic that one server carries for one session, counting uploads and downloads together. The default is `8589934592` bytes (8 GiB). Once a session reaches the limit, the server refuses its next Git requests with a `403`.

The count isn't a lifetime total for the session: it goes back to zero each time a sandbox picks up the session. If your workload needs more, raise the value or use `0` to remove the limit. Any nonzero value must be at least `1048576`.